**Q: Is "Claude Enterprise" just a bigger tier of the Claude Console? I figured it was one admin setup with more features.**

No. They are two kinds of organization with different purposes. A Claude Console organization is for building with the Claude API, so it's the one developers use when their code calls Claude. A Claude Enterprise organization is for using Claude apps such as claude.ai.

The distinction matters because the admin features that apply to you depend on which kind you have. Workspaces and service accounts, for example, are part of a Claude Console organization, while chats and projects are part of a Claude Enterprise organization. Before following any setup steps for members, spending, or data, work out which of the two kinds you're administering.